**How to run a repository review on a schedule with the Claude Agent SDK**

"Build a Scheduled Repository Reviewer" is a standalone recipe in the `claude_agent_sdk` folder of Anthropic's Claude Cookbooks, found at `scheduled_repository_reviewer/scheduled_repository_reviewer.ipynb`. It produces a read-only agent that performs one full baseline review of a repository and then short follow-ups, resuming its session between runs. The design follows these steps.

1. **Prepare for unattended runs.** Pre-approve the agent's tools and set `permission_mode="dontAsk"`.
2. **Bound each run.** Use `max_turns` to cap the number of turns and `max_budget_usd` to cap the spend.
3. **Run the baseline and save the session.** Capture `session_id` from the `ResultMessage` and persist it between invocations.
4. **Resume for the follow-up.** Pass `resume` on the next run so the same session continues.
5. **Make continuity checkable.** Give the follow-up an `output_format` schema that requires the reply to echo the previous review's id and its finding ids. The resume link is then a field you can assert on.
6. **Print greppable output.** Take the `VERDICT:` line from the structured reply's own field, and print the completion line only after success has been verified.
7. **Fail visibly.** Catch `ResultError` narrowly, so that a run exceeding one of its bounds exits non-zero with `REVIEW-RUN-INCOMPLETE`.
8. **Schedule it.** The notebook runs the first two cycles by hand, then ends by putting the reviewer on a schedule with the companion script `scheduled_review.py`.